Halfway through a long refactoring session, Dana edits her Claude Code configuration and saves it with a typo. Her hooks keep firing as before, but commands she had pre-approved in that same file are no longer treated as approved. She wonders how half a file can work.

What she sees is the behavior that Claude Code 2.1.359 brought on January 5, 2027. A settings file that gets a mistake during a session began keeping its last good version in force until the file is fixed. That fallback is partial: the hooks from the last good version stay active, while its allow rules do not.

So Dana's hooks are running from the version she had before the typo, and her allow rules are out of effect for as long as the mistake remains. The remedy is to correct the mistake in the settings file.